**Is there a monthly ceiling for Claude Approvals classifier spend, or only the per-run budget?**

There is a monthly one, and it lives outside the repository. Go to **Organization settings > Usage** (claude.ai/admin-settings/usage) and set a spend limit for classifier runs. Doing that takes an Owner role, so ask an Owner of your organization if you don't hold it.

The two controls do separate jobs. `budget` in a custom classifier's `def.yml` limits one run, while the spend limit in the Usage settings caps the month. Classifier runs that call a model are billed by tokens to the organization's usage credits. Claude Approvals is in public beta for organizations on Team and Enterprise plans.